`/v1/organizations/api_keys` is the base path for the Claude API's organization API key endpoints. Six operations sit under it. List is a GET on the base path itself. Retrieve is a GET and update is a POST, both on the path with a key's ID appended as `{api_key_id}`. The remaining three, enable, disable and revoke, are POST requests that add `/enable`, `/disable` or `/revoke` after the key's ID.